**Q: Someone told me Replit times its agent launches to Anthropic's model releases, sometimes to the very day. True?**

True. Anthropic's Replit case study says the pace of new Anthropic models has shaped Replit's product cadence: each release becomes the foundation for a new version of Replit's agent, often shipped the same day. Michele Catasta, President and Head of AI at Replit, said of early research previews, "It feels like receiving a shiny toy at Christmas," and called discovering a new model's capabilities the most exciting window of time before the grind to launch. He also said, "The moment Anthropic launched the new model, we launched our new agent the same day. There was an incredible marketing pop."